**Worked example: reading an archive response from Managed Agents on Amazon Bedrock**

A developer calls `POST /anthropic/v1/sessions/{session_id}/archive`, the beta endpoint that archives a Claude Managed Agents session on Amazon Bedrock. The response is a `BetaManagedAgentsBedrockSession` object with `"type": "session"`. Using the example 200 response, titled "Claim 2291", the developer answers three questions.

**Where is the output location?** The `resources` array holds an `s3_mount` entry:

```json
{
  "id": "sesrsc_011CZkZB2nPq8yVxKdE4wQ1b",
  "created_at": "2026-03-15T10:00:00Z",
  "description": "The finished claim report",
  "instructions": null,
  "is_output": true,
  "mount_as": "read_write",
  "mount_path": "/mnt/outputs",
  "region": "us-east-1",
  "s3_uri": "s3://acme-agents/outputs/sesn_011CZkZAtmR3yMPDzynEDxu7/",
  "type": "s3_mount",
  "updated_at": "2026-03-15T10:00:00Z"
}
```

This entry has `is_output` set to true, and its `s3_uri` gives the S3 location mounted at `/mnt/outputs`.

**What was the agent equipped with?** Under `agent`, the `skills` array lists `{"type": "sandbox_path", "path": "/opt/company-skills"}`. The `tools` array has one entry of type `agent_toolset_20260401`, whose `default_config` sets `enabled` to true and uses a `permission_policy` of type `always_ask`.

**What did the session consume?** In `usage`, the `server_tool_use` object shows `web_search_requests` at 3 and `web_fetch_requests` at 0. The `list_cost` object has `"amount": "2500"` and `"currency": "USD"`, and the amount is a string rather than a JSON number. Token counts come from `input_tokens`, `output_tokens`, `cache_read_input_tokens` and the two `cache_creation` fields, `ephemeral_1h_input_tokens` and `ephemeral_5m_input_tokens`. For time, `active_seconds` appears in both `usage` and `stats`, while `duration_seconds` appears only in `stats`.